`RUN-1` labels the recorded cold run (the first, unresumed review) in the Claude Cookbook's scheduled repository reviewer, a Claude Agent SDK recipe in Python published August 26, 2026. That run ended with `subtype=success` after 10 turns and 3 denials. It attempted `Glob`, `Read` and `StructuredOutput`, and returned `VERDICT: concerns` with one finding for each of the two planted defects. Other runs can split one defect into more than one finding.

```
RUN-1 session=2d83a97b-27ff-403e-a067-2fb5b6474d9b subtype=success turns=10 denials=3 cost_usd=0.0278 tools_attempted=Glob,Read,StructuredOutput
VERDICT: concerns
```